`EnvironmentWorker.handle_item()` handles one already-claimed work item in a self-hosted Claude Managed Agents environment (beta), and in Python it accepts four identifying arguments: `work_id`, `session_id`, `environment_id` and `work_secret`. TypeScript's `handleItem()` names them `workId`, `sessionId`, `environmentId` and `workSecret`. Go's `HandleItem()` uses `WorkID`, `SessionID`, `EnvironmentID` and `WorkSecret`. Any argument you omit is read from the matching environment variable: `ANTHROPIC_WORK_ID`, `ANTHROPIC_SESSION_ID`, `ANTHROPIC_ENVIRONMENT_ID` or `ANTHROPIC_WORK_SECRET`.